**Decision guide: revoking, archiving and setup tokens for MCP tunnels in Claude Enterprise**

An MCP tunnel connects Claude to MCP servers through a tunnel stack that you deploy. These questions settle common housekeeping choices.

*claude.ai shows "Limit of 10 tunnels reached". What frees a place?* The organization's maximum of 10 covers tunnels that aren't archived, so archiving one lowers the count. Include research preview tunnels in claude.ai in your tally, since each one counts.

*claude.ai shows "Limit of 2 certificates reached", or setup fails at the limit. Can I wait for one to expire?* Waiting won't help. A tunnel holds 2 certificate authorities (CAs), which sign the server certificate, and an expired CA certificate still occupies a slot. Only revocation removes it from the count.

*Do I need a setup token?* That depends on who creates the certificates. If the stack's setup component does, it needs a setup token, which lets it add, view, and revoke the tunnel's CAs. If you bring your own certificates, you need none, and the upkeep is different.

*Should the setup token stay valid afterward?* There's no need. It lasts 1 or 7 days, the running install doesn't use it, and an Owner revokes it after setup.

*My code uses a setup token directly. Is anything else required?* The tunnel certificate API, through which the setup component adds its CA, is in beta. Calls made with a setup token need the header `anthropic-beta: mcp-tunnels-2026-06-22`.

*Which expiries actually stop traffic?* Requests fail once the connect token, the server certificate, or the CA expires.